**Q: Our team is still choosing between AWS, Google Cloud and going direct to Anthropic. Where can we get the setup in which one Claude model asks a more capable one for a plan partway through a task?**

That setup is the advisor tool: a faster, lower-cost executor model consults a higher-intelligence advisor model mid-generation. It's offered on three platforms:

- the Claude API
- Claude Platform on AWS
- Claude Models on Google Cloud (Anthropic managed)

On all three it has beta status and works with select models only. The model lists aren't identical: Claude Mythos Preview, for example, is listed for the Claude API but for neither of the cloud platforms. Confirm that the models you plan to use are listed on the platform you pick.